**`OSError` and `json.JSONDecodeError` in the result journal**

`OSError` and `json.JSONDecodeError` are caught around the journal, the JSON file of saved subagent results in Anthropic's Python orchestration mode example for the Claude API. On a read, either exception produces an empty dictionary, which covers a missing, unreadable or invalid file:

```python
except (OSError, json.JSONDecodeError):
    return {}
```

On a write, an `OSError` is logged to stderr and the computed result is returned anyway:

```python
except OSError as error:
    print(f"[journal] write failed: {error}", file=sys.stderr)
return result
```